Hundreds of campsite descriptions need rewriting before summer, so the developer of a campground-listing service submits them as one bulk job. The code authenticates the way the live editor does, with the campground owner's credential. The job is refused with a 403 and no error code.

The live editor relies on linked billing, a Claude Platform beta in which a request made with a customer's access token is paid for by that customer. Not every Claude API endpoint takes such a token. Message Batches is one that doesn't, and it answers with a `403 permission_error` that has no error code.

The developer should send the batch as the app's operator service account. Its requests must be billed to the listing service, because one that bills a customer ends as an `errored` result. An organization that Anthropic has limited to billing customers can't use Message Batches at all.